During code review on a bike-rental support bot, two engineers disagree about a single string. The bot sends `claude-fable-5-1` to the Claude API. One engineer believes the name could later point to something different, the other believes it is fixed, and neither can cite anything beyond memory.

Claude Platform has a page for this dispute. "Model IDs and versioning," at https://platform.claude.com/docs/en/about-claude/models/model-ids-and-versions, explains how model IDs, aliases, and pinned snapshots work, so the reviewers should read it before choosing what to hard-code.

They also need the right spelling for their platform. Claude Fable 5.1 is `claude-fable-5-1` on the Claude API, Microsoft Foundry, Claude Platform on AWS and both Claude Models on Google Cloud offerings. On Amazon Bedrock it is `anthropic.claude-fable-5-1`, and on Amazon Bedrock (bedrock-runtime) it is `global.anthropic.claude-fable-5-1`.